An infrastructure engineer at a recipe-planning startup is cleaning up old entries in the key management service (KMS) and has flagged one encryption key for deletion. That key is the customer-managed encryption key on the organization's default workspace on the Claude API.

Before deleting it, the engineer needs to consider organization webhooks, the beta (header `webhooks-2026-10-07`) that sends events about the organization to registered endpoints. Anthropic stores those endpoints in the default workspace, and an endpoint depends on the key once the key encrypts any of its values.

An unusable key normally causes failures that end when Anthropic can use it again. Deleting the key in the KMS makes them permanent. Deliveries, get requests, and delete requests keep failing for dependent endpoints, and list requests keep failing if any endpoint depends on the key. Starting over isn't possible, because the organization can't create another organization webhook endpoint.